**Restored last night's database backup, and now one customer's fresh Claude access token is dead. How?**

*The access token in our cache was minutes old.*

The backup probably held a refresh token that had since been replaced. Claude Platform OAuth (a beta service) makes each refresh token single use: a refresh hands back a new one that takes its place. If a replaced refresh token is sent again more than 30 seconds later, the tokens of that `billing:attribution` connection are all revoked, and that includes the current access token.

So when your restored system refreshed with the stale value, it took down the cached token too. For these customer-billing connections, only the most recently returned `refresh_token` should ever go to the token endpoint.